The Nooks plugin, according to its listing in the Claude marketplace, lets a user put questions to Claude about three subjects: deals, calls and pipeline. The answers are grounded in that user's own Nooks data. In the listing's words: "Ask about your deals, calls and pipeline in Claude, grounded in your Nooks data." Nooks is described there as a Revenue Agent Platform for human sellers and AI agents.